**MCP `list_changed` notifications**

`list_changed` notifications from MCP (Model Context Protocol) servers gained support in Claude Code 2.1.0, released on January 7, 2026. They allow an MCP server to update its available tools, prompts and resources dynamically. The update takes place without requiring a reconnection between Claude Code and the server that sent the notification.

```
list_changed
```